**Q: I heard video should be capped at 30 frames per second in a Zoom Video SDK Windows app so the interface doesn't freeze. True?**

True. The production checklist in the Zoom plugin's UI Integration Guide for the Zoom Video SDK on Windows says to throttle video at 30fps to prevent the UI from locking. A separate threading item says to marshal all UI updates to the main thread, meaning they are handed over to run there. The guide's review credited both C# samples on these points. Each applied a 30fps limit, the WinForms sample marshaled with `InvokeRequired` and `BeginInvoke`, and the WPF sample used the `Dispatcher` with `CheckAccess()` and `BeginInvoke`.